**Q: I've been reading about the prebuilt LangChain hub prompt for Claude XML agents, and I'm curious how the back-and-forth works. How does the model ask for a tool, see the result and signal that it's finished?**

The `hwchase17/xml-agent-convo` prompt, used in the Claude Cookbook's Python tutorial "Claude RAG agents with LangChain v1" (March 14, 2024, langchain 0.1.11), assigns tags to each step. It instructs the model to call a tool with `<tool></tool>` and `<tool_input></tool_input>`, says the result will come back in `<observation></observation>`, and asks for the closing reply between `<final_answer></final_answer>` tags. The prompt demonstrates this with a weather search:

```
<tool>search</tool><tool_input>weather in SF</tool_input>
<observation>64 degrees</observation>

<final_answer>The weather in SF is 64 degrees</final_answer>
```